An internal form at a board-game publisher lets designers pick helpers for a rulebook-editing agent. The developer who turns those picks into configuration needs every valid way to name a helper.

In Claude Managed Agents (beta), helpers that already exist go in a `predefined_agents` list, under `subagents` or `workflows` in the `multiagent` block. An entry of either list takes one of four forms:

* `{"type": "agent", "id": agent.id}` references a created agent by ID. It is pinned to that agent's latest version when the listing agent is created, or when an update sends the list.
* `{"type": "agent", "id": agent.id, "version": agent.version}` pins a specific version.
* `agent.id` alone, as a string, is short for `{"type": "agent", "id": agent.id}`.
* `{"type": "self"}` lists the agent itself, so copies of it can do the work.

These lists are part of the `multiagent_20261001` type, which Amazon Bedrock doesn't accept.